**`ccr_agent_` names use their own vocabulary**

`ccr_agent_` opens the name of every Claude Tag event in the Activity Feed, and the words in those names differ from the product's:

| Word in event names | Claude Tag meaning |
| --- | --- |
| agent | A Slack channel or Slack workspace |
| proxy profile | A Bundle |
| proxy rule | A domain entry, or the hosts and paths that get a Bundle credential |

These events come from changes made in claude.ai or with the Claude Tag API, a beta for Claude Enterprise organizations.